**Two template files compared: `viewer.html` and `generator_template.js`**

The algorithmic-art skill in Anthropic's anthropics/skills repository ships two resources under `templates/`. They play different roles, and the skill is specific about how Claude should use each.

| | `templates/viewer.html` | `templates/generator_template.js` |
|---|---|---|
| Role | Required starting point for all HTML artifacts | Reference for p5.js best practices and code structure principles |
| What it contains | The exact structure and Anthropic branding, with extensive comments marking what to keep versus replace | Examples of organizing parameters, using seeded randomness and structuring classes |
| How it is used | Copied as the foundation and partly edited | Read for its principles, which are applied to a new algorithm |
| Stated limit | A starting point, not inspiration | Not a pattern menu |

For the viewer, the division is fixed. Layout structure, sidebar organization, Anthropic colors and fonts, seed controls and action buttons are kept unchanged. The p5.js algorithm, the parameter definitions and the controls in the Parameters section are replaced for each artwork.

The JavaScript file works differently. It is not a catalog from which Claude picks a finished pattern. Its lessons on parameters, seeding and classes are meant to help build unique algorithms. The resulting code also does not live beside the page as its own file: the skill tells Claude to embed algorithms inline in the HTML artifact and not to create separate .js files.

Taken together, the viewer supplies the consistent frame around the art, and the generator template supplies habits for writing the code that goes inside that frame.